**Q: Moving from the Claude API to AWS. Does the Opus 5.6 model name change?**

A: That depends on which AWS offering you pick, because there are two. Claude Platform on AWS keeps the ID you already use. Amazon Bedrock (bedrock-runtime) has its own longer form:

```text
Claude Platform on AWS:            claude-opus-5-6
Amazon Bedrock (bedrock-runtime):  global.anthropic.claude-opus-5-6
```

Bedrock is the only platform where the Claude Opus 5.6 ID differs. The plain `claude-opus-5-6` string applies on the Claude API, Microsoft Foundry, Claude Platform on AWS, and both variants of Claude Models on Google Cloud (Google managed and Anthropic managed).